**`Ctrl+B` in Claude Code**

`Ctrl+B` is the Claude Code shortcut that moves a regular Bash tool invocation to the background, where it keeps executing while you go on working in the session. Inside tmux, the shortcut has to be pressed twice because of tmux's prefix key. The key is one of two ways to background a command. The other is to ask for it in your prompt, by telling Claude Code to run the command in the background.